**Listing background work and scheduled prompts when an agent stops**

Oskar runs a release agent built on the TypeScript Agent SDK. When it stops, he wants a printout of its background jobs and scheduled prompts. Until now he has kept his own list in a spreadsheet.

The inputs of the `Stop` and `SubagentStop` hook events can carry both lists, in the optional arrays `background_tasks` and `session_crons`. Each `BackgroundTaskSummary` has `id`, `type`, `status` and `description`, plus optional `command`, `agent_type`, `server`, `tool` and `name`. Each `SessionCronSummary` has `id`, `schedule`, a boolean `recurring` and `prompt`, and all four are required.

```typescript
function report(input: StopHookInput | SubagentStopHookInput) {
  for (const task of input.background_tasks ?? []) {
    console.log(task.id, task.type, task.status, task.description);
  }
  for (const cron of input.session_crons ?? []) {
    console.log(cron.id, cron.schedule, cron.recurring, cron.prompt);
  }
}
```

Either array may be absent, which is why the loops default to an empty list.